**New to this and staring at an empty shell. What folders do I make before writing any Docker Compose files for a Claude Enterprise MCP tunnel?**

Two commands on the Linux host create the layout. The first makes the deployment directory with its `config` folder and moves you into it, and the second makes `data` with mode `0700`, owned by user and group 65532.

```bash
mkdir -p mcp-tunnel/config && cd mcp-tunnel
sudo install -d -m 0700 -o 65532 -g 65532 data
```

Check one thing before you run them. If this host already runs a tunnel stack from a directory named `mcp-tunnel`, pick another install name. Reusing the name replaces the running stack's containers and can overwrite its files. Run the remaining deployment commands from inside the new directory.